Rahul's analytics team has just been given its own workspace in the company's Claude organization. As the team's DevOps engineer, he wants to attach that workspace to an existing federated access policy and then confirm that it shows up there.

The policy is a federation rule, and the Claude API's beta organization reference handles a rule's workspaces on a path beneath the rule:

```
POST /v1/organizations/federation_rules/{federation_rule_id}/workspaces
GET  /v1/organizations/federation_rules/{federation_rule_id}/workspaces
```

Add Federation Rule Workspace is the **POST**. List Federation Rule Workspaces is the **GET**, which Rahul calls afterward to see the rule's workspaces. In both, `{federation_rule_id}` is the ID of the rule. An OAuth access token with the `org:admin` scope is required for each, and Admin API keys are not accepted. The token comes from `ant auth login --scope org:admin` or a workload identity federation rule.